**Technique: slicing an oversized job into several Claude message batches in Go**

One batch in the Message Batches API holds at most 100,000 requests or 256 MB. A job that breaks either limit has to be submitted as several batches, and the Go SDK's types make the split simple.

Three types nest inside each other. `anthropic.MessageBatchNewParams` is the batch, and its `Requests` field is a slice of `anthropic.MessageBatchNewParamsRequest`. Each of those carries a `CustomID` string and `Params`, an `anthropic.MessageBatchNewParamsRequestParams` with the model, `MaxTokens` and messages. Only the middle layer is a slice, so that is the layer to cut:

```go
// all is a []anthropic.MessageBatchNewParamsRequest built earlier
const chunk = 100000
var ids []string
for start := 0; start < len(all); start += chunk {
    end := start + chunk
    if end > len(all) {
        end = len(all)
    }
    batch, err := client.Messages.Batches.New(ctx, anthropic.MessageBatchNewParams{
        Requests: all[start:end],
    })
    if err != nil {
        log.Fatal(err)
    }
    ids = append(ids, batch.ID)
}
```

This loop enforces the count limit only. Batches support vision, tools, caching and most other Messages API features, and requests with heavy content such as images or long documents can add up to 256 MB well before 100,000 of them are gathered. For such jobs, lower `chunk` until each batch fits.

Splitting does not change what a request may contain. While building `all`, keep out `stream`, `speed`, `fallbacks` and `max_tokens: 0`, none of which a batch request can set, along with async tools (the wait tool, or `status` on a `tool_result`).